An agent at Callum's equipment rental firm keeps rejecting one legitimate damage waiver, and he assumes the cheap research helpers missed something. Before upgrading them, he should read both their findings and the rules his deciding call receives on the Claude API.

The Claude Cookbook's "Cost Optimization on the Claude API" (August 9, 2026) traced a similar error. Its decomposed claims agent used Haiku subagents for facts and a Sonnet call that decided from a rule card, a condensed version of the underwriting manual. One routine claim was wrongly denied in both trials. The Haiku subagents had done their job and surfaced that the unauthorized driver was the policyholder's son living at home. The rule card carried the relevant exclusion but not the exception that the manual attaches to it, so Sonnet denied a claim the full manual would have approved. Callum should compare his condensed rules against the original clause.